# A repository search for code that predates Claude Fable 5.2

Much of the cleanup for an older Claude Opus integration shows up as literal strings. These searches locate it in Messages API code headed for `claude-fable-5-2`.

```bash
grep -rnE "effort-2025-11-24|interleaved-thinking-2025-05-14" .
grep -rnE "fine-grained-tool-streaming-2025-05-14" .
grep -rnE "token-efficient-tools-2025-02-19|output-128k-2025-02-19" .
grep -rnE "output_format" .
grep -rnE "undo_edit" .
```

**Line 1** finds two beta headers to delete when the starting model is Claude Opus 4.5 or earlier.

**Line 2** applies to the same models, but deletion is half the job. After removing the header, turn on fine-grained streaming individually for each user-defined tool that needs it.

**Line 3** finds the two headers to delete when starting from Claude Opus 4.1 or earlier.

**Line 4** applies to Claude Opus 4.5 or earlier. The new name is `output_config.format`, written `output_config.format_` in Ruby, `outputConfig.format` in Java and PHP, and `OutputConfig.Format` in C# and Go. Organizations with customer-managed encryption keys send neither parameter and check the JSON themselves.

**Line 5** applies to Claude Opus 4.1 or earlier. Code that uses the text editor tool's `undo_edit` command is removed. The text editor, code execution and computer use tools move to their latest versions, and the editor is named `str_replace_based_edit_tool`.

Three items need reading by eye:

- Any context-window beta header is removed for Claude Opus 4.7 or earlier.
- Hand-written tool input parsing gives way to a standard JSON parser for Claude Opus 4.5 or earlier.
- Exact comparisons against a tool call's string parameters must tolerate trailing newlines for Claude Opus 4.1 or earlier.